Dozens of volunteers can edit the `AGENTS.md` of an open-source translation project. Its helper app wants Claude to see the file immediately, without waiting for Claude to ask and without presenting it as trusted text.

With the Claude API, the app can author the tool call itself. It declares a file-reading tool on the first request, or adds one later in a system message, and answers Claude's calls to it. After the next user message, it appends an `assistant` `tool_use` and, directly afterwards, a `user` `tool_result` with the same ID:

```json
[
  { "role": "user", "content": "Check the French strings." },
  { "role": "assistant", "content": [
    { "type": "tool_use", "id": "toolu_app_agents_md_1", "name": "read_file", "input": { "path": "AGENTS.md" } }
  ] },
  { "role": "user", "content": [
    { "type": "tool_result", "tool_use_id": "toolu_app_agents_md_1", "content": "The file's text" }
  ] }
]
```

Claude replies after that. Because this only appends, it suits models with preserved thinking, such as Claude Opus 5.6.